Mei, a data analyst at a customer support outsourcer, has a script that loops through two lists found in the company's phone data to build a weekly report. A colleague warns her that those lists are on their way out, and she wants to know how long she has and whether the two expire together.

Her script reads the legacy Zoom Phone array fields `call_log` and `call_path`. According to the Zoom Phone deprecation notes in the Zoom plugin, a partner-built Claude plugin in the anthropics/knowledge-work-plugins repository, both arrays have the same deprecation date: November 2026.

That date is listed separately from, and falls later than, two others in the notes' timeline: April 2026 for full deprecation of the legacy Call Logs API (v1) and May 2026 for the legacy Call Log webhooks (v1). Mei can record one November 2026 deadline covering both fields.